A content designer for a fitness app has written a cheerful character for the coaching agent and a formal one for the billing agent. The team now plans to run a single agent, and she asks what happens to the two personalities.

In Anthropic's single-agent-loop-kit, a starter kit for moving a router and its specialist subagents toward one agent loop, the main prompt owns voice. That is why the audit step (Step 0) has Claude flag persona and tone instructions as it reads each subagent's prompt, and record them under "Prompt notes" in the plan.

The same step states that a persona does not earn a subagent its own context: "One agent should have one voice." Even a subagent that stays as a tool, with the verdict `as-tool`, returns a structured result and has no voice of its own.